A company's generated brand guidelines need a place to record wording that works badly and what to say in its place. Tribe AI's Brand Voice plugin for Claude Cowork captures each such case as an anti-pattern with three parts: the offending phrase or pattern, the problem that results from it, and a better alternative. These entries are collected under "Language to Avoid" in the guideline template used by the plugin's guideline-generation skill, which is published in Anthropic's knowledge-work-plugins repository.